A reviewer on a theater's stage-management assistant wants proof that a patch works. The patch stops the app from deleting a cue reminder out of an old user message before resending history to Claude Fable 5.1.

That deletion matters because of preserved thinking: the Claude API checks each replayed `thinking` block against the conversation that produced it. The test for one fix is the pair diff, meaning `prefix_diff.py` run on the two requests where the conversation first broke. Before the patch the output included this attribution line:

```text
messages[2] (user) content[1] (text) removed
```

The patch is correct when that particular line disappears, even if lines from unrelated edits remain. A diff whose line goes to MATCH is kept. One exception applies: if a behavior-affecting fix clears its line but moves the quality eval, it is recorded and reverted, unless it was made for safety.